For each car on the lift, an auto-repair shop's tablet app opens one job with its diagnostics agent. The TypeScript backend developer is sketching routes for the job itself, its activity, its strands of work and its attached material.

A Claude Managed Agents (beta) session matches that shape: the session is the job, and three SDK resources nest beneath it.

```
client.beta.sessions            create retrieve update list delete archive
client.beta.sessions.events     list send stream
client.beta.sessions.threads    list retrieve archive
client.beta.sessions.resources  add retrieve update list delete
```

The job routes map to `sessions`, activity to `sessions.events`, strands to `sessions.threads` and attached material to `sessions.resources`. The verb sets differ, so one uniform route template will not work. Resources use `add` where the session uses `create`, and threads can be archived but not deleted. Python uses the same names.